**Q: We've evaluated specific Claude models and want control over the order they're tried after a refusal. Can we chain them, and how many?**

Up to three. Server-side fallback (beta, Messages API) accepts a list of model entries in `fallbacks`, and the API tries them in the order given, stopping when one answers. This Python SDK request starts on `claude-opus-5-5`, moves to `claude-opus-5` after a refusal, and then to `claude-opus-4-8` if needed:

```python
client = anthropic.Anthropic()

response = client.beta.messages.create(
    model="claude-opus-5-5",
    max_tokens=1024,
    fallbacks=[
        {"model": "claude-opus-5"},
        {"model": "claude-opus-4-8"},
    ],
    messages=[{"role": "user", "content": "How do I prevent buffer overflows in C?"}],
    betas=["server-side-fallback-2026-07-01"],
)
```

Every listed model has to be a permitted fallback for the requested model.